**`read_resource` and the OneNote list tools**

`read_resource` fetches one specific item for Claude through the local Microsoft 365 connector in Claude Desktop, such as a message, an event, a file, or a OneNote page. Two further tools cover OneNote: `onenote_list_notebooks` lists notebooks with their sections, and `onenote_list_pages` lists the pages of a section. Both listing tools need the Microsoft Graph scope `Notes.Read` or `Notes.Read.All`. OneNote isn't available where `azureCloud` is `us-gov-high` or `us-gov-dod`.